A developer maintaining a fork of a crypto accounting plugin wants to nudge the two wallet circles outward in its transaction picture. In the tres-tx-story skill, part of the TRES Finance plugin for Claude Code, that is off the table: the skill draws its flow diagram as an SVG with a viewBox width of 640 and marks the node positions "do not change these".

```
Left wallet circle:    cx=90,  cy=node_centre_y, r=46
Contract rect:         x=248,  y=node_centre_y-55, width=160, height=110, rx=12
Right wallet circle:   cx=550, cy=node_centre_y, r=46
```

Only the vertical centre varies. `node_centre_y` is calculated as 50 + (N × 34) / 2, where N is the number of non-gas arrows, and both circles sit on it. The arrows' x coordinates are derived from these node edges, which the skill says keeps labels in the clear gap between nodes.